Searching the documentation for "Streaming join context" as one identifier, Rafael finds nothing. He tries the usual `ZoomVideoSDK` prefix for proxy configuration and video preferences too, again without a match.

The names he wants are spelled unusually in the Zoom plugin's Windows API reference for the Zoom Video SDK, found in anthropics/knowledge-work-plugins:

```cpp
struct ZoomVideoSDKSteamingJoinContext {
    // Streaming join context
};

struct tagVideoPreferenceSetting {
    // Video preference settings
};

struct tagProxySettings {
    // Proxy configuration
};
```

The streaming join context struct is written "Steaming", with no r after the t, in that reference. The other two begin with a lowercase `tag`: `tagVideoPreferenceSetting` is singular and covers video preference settings, while `tagProxySettings` is plural and covers proxy configuration. The reference lists no fields for any of the three, only these comments.